**Q: A library we want is under BUSL and all its code is public, so it's open source and we can use it freely, correct?**

Incorrect, in the view of the `oss-review` skill in Anthropic's claude-for-legal ip-legal plugin. It places SSPL, BUSL, Commons Clause, Elastic License, Confluent Community and the fair-source family in a "non-OSI source-available" bucket and states that they are not open source. Such licenses restrict commercial use, competing-service use or both, so the specific license has to be read.

A separate "other / custom / unknown" bucket covers vendor-specific licenses, proprietary licenses, a missing license file, and conflicts between the license file and file headers. The skill's instruction for that bucket is to stop and not treat the package as permissive by default.